Does the finding about cheaper runs without a budget apply to the Claude API's task budgets beta? It does not, since that feature was outside the testing. Anthropic measured something else: Claude Fable 5.2, doing coding work at `high` and `xhigh` effort, cost less with equivalent performance once a large budget was taken out of the prompt text. Because the stated size affects spending, try your tasks with that text removed. The practice in question is a token budget shown to the model by the harness.